Kenji has just taken over developer tooling at a robotics startup. Several groups of engineers have their own centrally managed Claude Code settings, and he cannot tell from the handover notes which groups those are or which one ranks above the others.

One request in the Claude API's beta Organization endpoints answers both questions:

```
GET /v1/organizations/claude_code/managed_settings/rbac_groups
```

It lists the RBAC Groups, the groups that organization members belong to, that have Claude Code managed settings. The order is meaningful: the list runs highest precedence first, so the group at the top has the highest precedence and the group at the bottom has the lowest. To read what a listed group's settings actually are, Kenji then sends `GET` to `/v1/organizations/claude_code/managed_settings/rbac_groups/{rbac_group_id}`.